In the middle of an on-call shift, Farah wants a quick answer from her terminal about which service accounts are in a particular Claude workspace, without writing a program.

A single curl call to the Claude API's List Service Account Workspace Members endpoint does it:

```bash
curl https://api.anthropic.com/v1/organizations/workspaces/$WORKSPACE_ID/service_accounts \
    -H 'anthropic-version: 2026-10-21' \
    -H "Authorization: Bearer $ANTHROPIC_API_KEY"
```

She sets `WORKSPACE_ID` to the ID of the workspace. The variable name `ANTHROPIC_API_KEY` can mislead: the bearer token has to be an OAuth access token with the `org:admin` scope, from `ant auth login --scope org:admin` or a workload identity federation rule, and Admin API keys are not accepted. The `anthropic-version` header is optional. Farah gets back up to 20 members by default in `data`, plus a `next_page` cursor, and a 400 if the workspace is archived.